A nonprofit's communications lead wants a generated fundraising presentation to carry the organization's palette inside the file's theme, so the deck can be restyled in one place.

The `pptx` skill in Anthropic's anthropics/skills repository supplies `scripts/apply_theme.js` for its structured decks, meaning decks built on a theme, layouts, placeholders and sections. It is a Node module that exports `applyTheme`. Called after the `pptxgenjs` library has saved the deck with `pres.writeFile()`, it writes the colors and name from a `THEME` object into the deck's theme, escaping the name for XML.

```js
const { applyTheme } = require("<this skill's directory>/scripts/apply_theme.js");
// after pres.writeFile()
await applyTheme("deck.pptx", THEME);
```

The same script runs from the command line, taking the theme from a JSON file:

```
node scripts/apply_theme.js deck.pptx theme.json
```